**Q: I'm a brand-new 1L and haven't written a single outline yet. What happens when the law-student plugin's setup asks for them?**

You can share whatever else you have and move on. In Anthropic's claude-for-legal law-student plugin, the `/law-student:cold-start-interview` skill tells Claude to make an offer at the end of the materials intake if no outlines were shared: "Want me to write a starter outline skeleton for your most-avoided subject, in the format you described? You can edit it as you go and it seeds the outline builder for future runs." The skeleton targets the subject you said you keep not studying, follows the outlining format you described, and gives `/law-student:outline-builder` something to start from later.